Marisol runs a remote Model Context Protocol (MCP) server that books meeting rooms for her company. Halfway through a booking, her tool needs the person to pick a floor and a head count. For now the tool fails with a message, and the person has to start over.

MCP elicitation fits this need. It is the part of MCP that lets a server ask the person using Claude for input during a tool call. A request takes one of two shapes. A form is built by Claude from a schema that the server sends, which suits Marisol's floor and head count. A link is opened by the person in their browser. She should target MCP specification version 2026-07-28 and follow the specification's pages on Elicitation and multi round-trip requests to send the request and handle the answer safely.